**Q: I'm building an MCP client and figured icons are harmless pictures, so I can load whatever URL a server sends. Any catch?**

There are two mandatory precautions. The Model Context Protocol proposal SEP-973 (created 2025-07-15) says that consumers of icons MUST take steps to ensure the URLs serving icons come from the same domain as the client/server or from a trusted domain. Fetching an arbitrary address without any check does not meet that rule. Consumers also MUST take appropriate precautions when consuming SVGs, because an SVG file can contain executable JavaScript. If your client renders `image/svg+xml` icons, handle them as potentially active content. SEP-973 is a record of the accepted design, so confirm the present wording in the current MCP specification.